**`anthropic.BetaTextBlock` as the switch case**

`anthropic.BetaTextBlock` is the type that text content takes in the final `*BetaMessage` from the Anthropic Go SDK's beta tool runner. Each element of `message.Content` is a `BetaContentBlockUnion`; calling `AsAny()` on it inside a type switch exposes the concrete block, and `block.Text` then holds Claude's words. `TextBlock`, without the prefix, is the wrong type for this case. Here `message` is the result of `runner.RunToCompletion`.

```go
for _, block := range message.Content {
    switch block := block.AsAny().(type) {
    case anthropic.BetaTextBlock:
        fmt.Println(block.Text)
    }
}
```